A dead trademark does not bar a newly proposed mark, yet it can still matter on two points: fame, and the rights of a predecessor. For a first-pass clearance, that means noting whether each similar mark is registered, pending, abandoned or cancelled. This position on dead marks, and the four-value status field that goes with it, comes from `/ip-legal:clearance`, the trademark clearance skill in the ip-legal plugin of Anthropic's claude-for-legal repository.